**Q: Adding a tool doesn't touch my messages, so the cache should survive, right? Same for switching effort?**

Not in Anthropic's measurement. On the Claude API, with Claude Sonnet 5 and the 5-minute prompt cache, a long-running triage agent made two mid-session changes: it moved from low effort to the default effort, and later it added one tool. Each change forced context that was already cached to be written again instead of read. The effort switch rewrote 39,000 cached tokens, and the new tool rewrote 60,000. Together those re-writes cost $0.23 USD per session, out of an average session total of $0.95 USD. Treat both edits as cache-breaking when you plan a long session like this one.